**Q: My understanding is that diagnoses from the oncall-kit's Claude agent use a fixed format, not free-form text. Is that right, and what's in it?**

That's right. In Anthropic's oncall-kit, every diagnosis that the Claude on-call agent posts has the same shape, with six parts in this order:

1. What's happening
2. Root cause, with a confidence level
3. Blast radius
4. Proposed fix
5. What was ruled out
6. A "would change my mind" line

The kit's ONBOARD.md describes this layout for engineers joining the channel. The confidence level is attached to the root cause, and the closing "would change my mind" line names what a doubtful reader should check.